**Multi-tenant app: where in the lifecycle should I create the `confirm` callable?**

Create it when you create the toolset, one for one. The example for Claude's browser toolset (beta, Python and TypeScript SDKs) uses a factory, `make_confirm()` in Python and `makeConfirm()` in TypeScript, and each call hands back a callable whose `granted` set of remembered approvals starts empty:

```python
def make_confirm():
    granted: set[tuple[str, str, str]] = set()

    def confirm(context) -> bool:
        ...  # asks a person and records approvals in granted

    return confirm
```

Call the factory once per toolset, passing the result as `confirm=make_confirm()`, and give every user a toolset of their own. The set lives inside the returned callable, so reusing one callable across users would also reuse the approvals it has recorded.